**Q: What will my screen reader actually say while I work in the Claude Code chat panel in VS Code? I'm worried it'll read out every line of code.**

Code blocks in announced replies are summarized as a line count. On Claude Code VS Code extension version 2.1.236 or later, your screen reader announces four kinds of chat panel events:

- **Replies:** each one is announced once it's complete.
- **Requests:** permission prompts, questions from Claude, and plans that are ready for your review.
- **Status changes:** for example, Claude starting work, being ready for input, or queuing your message.
- **Errors and consent prompts:** errors in the conversation, the usage-credits consent prompt, and the flagged-request prompt.

The chat panel needs no setup for these announcements.